Judging whether an investment memo is formatted well enough for a committee requires looking at the real file, with its fonts, spacing hierarchy and formatted tables in place. Downloading and opening the document is the way to do that, and it also allows further editing. What appears inside the conversation with Claude is only a preview, and it may leave out those finishing details. The memo workflow with financial data connectors draws on Claude Enterprise capabilities.